Human review does not keep a statement like "we do not use AI in employment decisions" true once an AI-assisted hiring screening tool has been approved. Even if the AI Impact Assessment (AIA) made human review a condition, AI now plays a part in employment decisions, so the policy wording is inaccurate and has to change. This illustrative scenario is the example of a REQUIRED update given in policy-monitor, a skill in the ai-governance-legal plugin of anthropics/claude-for-legal.